**Q: So if I worked at Block and had never written a line of SQL, I could still get answers from company data myself?**

Yes, that is how Anthropic's case study describes it. In Block's setup of codename goose, its open source AI agent using Claude in Databricks, the model writes the SQL, sends it to the data endpoint and brings the insights back. A person with no SQL knowledge can solve their own data problems this way. Product teams and non-technical employees at Block can answer data questions without waiting for data scientists to do it for them.